Showing a live summary and extracted action items in a side panel during a Zoom meeting is the outcome of one Electron desktop design. To get there, the meeting join goes through the Electron SDK, and local or remote AI services receive their input from raw data or AI-related modules. In the Zoom plugin for Claude (`partner-built/zoom-plugin` in `anthropics/knowledge-work-plugins`), the Meeting SDK Electron skill names this scenario the "AI-assisted desktop meeting copilot".